Other directories on a host may also be called `data`, so a removed Docker Compose install of a Claude Enterprise MCP tunnel has its credentials deleted by full path:

```bash
sudo rm -r /path/to/mcp-tunnel/data
```

Aim it at the departing install alone, and after moving the certificate authority (CA), verify first that the new first host has it. Backups of the credentials go once no install uses that CA. This is the delete-credentials step, which exists so a new install doesn't pick up the CA again.